# Decision guide: plugin, project or custom skill for SOX work in Claude Cowork

Claude Cowork gives finance teams several building blocks for controls work. The right one depends on the need.

| Need | Use |
|---|---|
| Sample selections, testing workpapers or control assessments | `/sox-testing` in the Finance plugin |
| Ready-made help with audit prep or month-end close | The Finance plugin |
| A narrative, matrix and flowchart before the plugin is available | A plain prompt |
| Several processes to document in one cycle | A project |
| Output that follows your own rules from then on | A custom skill |

**Choose the Finance plugin** for a starting point. Its scope runs from journal entries and reconciliation to financial statements and variance analysis, and it includes close and compliance skills. Its `/sox-testing` skill is already set up to list the controls to test and build testing workpapers.

**Go without the plugin** if your admin manages plugins and hasn't made it available yet. The prompt asking for a process narrative, a risk and control matrix (RCM) and a flowchart doesn't depend on it.

**Create a project** from the parent Controls folder when more than one process needs documenting, so that the RCM template and house style stay attached.

**Build a custom skill** when your standards should apply on every run. Tell Claude your rules, such as your RCM columns and control-ID scheme, then ask:

```text
Make what we've done in this task so far into a skill called /controls-package.
```

Review the skill, and save it if Claude hasn't already.